# Worked example: two Zoom meetings, two video formats

Suppose one application must receive video from two Zoom meetings at the same time, the first as H.264 at 1080p and the second as JPG frames at 480p. The RTMS SDK quickstart in the partner-built Zoom plugin (`anthropics/knowledge-work-plugins`) supplies the pieces through `@zoom/rtms`, Zoom's SDK for receiving RTMS media.

**Structure.** For several concurrent connections the quickstart uses its class-based approach. `rtms.Client.initialize()` runs a single time, then each meeting gets its own `new rtms.Client()` with its own callbacks and its own `join` call.

**Codes.** In `setVideoParams`, `codec` is 5 for JPG, 6 for PNG or 7 for H.264. `resolution` is 1 for SD (480p), 2 for HD (720p), 3 for FHD (1080p) or 4 for QHD (1440p). `dataOpt: 3` picks the single active speaker. The first meeting thus needs codec 7 with resolution 3, and the second needs codec 5 with resolution 1, held to JPG's limit of 5 frames per second.

```javascript
import rtms from "@zoom/rtms";

rtms.Client.initialize();

const client1 = new rtms.Client();
const client2 = new rtms.Client();

client1.setVideoParams({ contentType: 3, codec: 7, resolution: 3, fps: 25, dataOpt: 3 });
client2.setVideoParams({ contentType: 3, codec: 5, resolution: 1, fps: 5, dataOpt: 3 });

client1.onVideoData((buffer, timestamp, trackId, metadata) => {
  console.log(`[Meeting 1] ${buffer.length} bytes`);
});
client2.onVideoData((buffer, timestamp, trackId, metadata) => {
  console.log(`[Meeting 2] ${buffer.length} bytes`);
});

client1.join(meeting1Payload);
client2.join(meeting2Payload);
```

**Order of calls.** If either client also configures audio, place `setAudioParams` after `setVideoParams`. The quickstart gives this ordering as the fix when video parameters are ignored.